**Q: My colleague holds Member status in the MCP project, so she's automatically a WG Member in any group she joins, right?**

No. In the Model Context Protocol (MCP) project these are two separate things. Member is a project-wide role, while WG Member is a tier held within a single group by sustained contributors with demonstrated expertise. A person can be a WG Member without Member status, and a project Member may hold no WG Member tier at all.

If she is joining an interest group, the tier may not exist there. MCP interest groups primarily operate with Observers, Participants and Facilitators. An interest group may adopt the WG Member tier if its work warrants formal decision-making.